Coming from an online furniture shop, a newly hired support manager at a theater box office wonders why her old playbook keeps failing. Anthropic's StubHub case study offers an explanation from the ticket business. Ticketing, it says, runs on unforgiving deadlines in a way that traditional e-commerce does not. People who contact support are often only hours or minutes away from their event, so a delayed response could mean a missed concert or a ruined special occasion. The case study says traditional support models couldn't meet those demands at StubHub. The company had to reduce response times dramatically and keep service quality high, while handling increasingly complex issues around order tracking, ticket access and last-minute policy questions. StubHub's answer was to build its support on Claude.